**Agenda: a workshop to define categories for Claude ticket routing**

**Purpose.** The group will leave with a list of user intent categories, the labels that Claude assigns to support tickets according to what the customer wants. The list is crucial because Claude's routing ability is directly proportional to how well the categories are defined. Anthropic's example categories serve as starting material.

**Part 1: questions and opinions about the product**
- Product information: feature inquiries, product compatibility questions, pricing information, availability inquiries
- User guidance: how-to questions, feature usage assistance, best practices advice, troubleshooting guidance
- Feedback: bug reports, feature requests, general feedback or suggestions, complaints

**Part 2: accounts, orders and services**
- Account management: password reset, account access issues, billing inquiries, subscription changes
- Order-related: order status inquiries, shipping information, returns and exchanges, order modifications
- Service request: installation assistance, upgrade requests, maintenance scheduling, service cancellation

**Part 3: sensitive and pressing matters**
- Emergency support: critical system failures, urgent security issues, time-sensitive problems
- Security concerns: data privacy inquiries, suspicious activity reports, security feature assistance
- Compliance and legal: regulatory compliance questions, terms of service inquiries, legal documentation requests

**Part 4: signals beyond intent.** Decide whether urgency, customer type, SLAs (service level agreements) or language should also shape routing and prioritization.

**Part 5: labeling and later changes.** Assign someone to gather labeled examples. A few dozen are enough for Claude's pre-trained model to classify tickets effectively, in contrast to the massive labeled datasets that traditional machine learning requires. The list can also be revised as product or customer needs evolve. Claude adapts to added classes and changed definitions without extensive relabeling, while altering an established traditional system is laborious and data-intensive.